June 2026 is the month where training data ends for the three Claude models numbered 5.5. Switching among them does not change how recent the model's knowledge is, since the knowledge cutoff, or end date of the training data, is identical. Events after that month may be unknown to all three. The models are Claude Opus 5.5, Claude Sonnet 5.5 and Claude Haiku 5.5.